**`deleteSession()` and `ENOTEMPTY`**

`deleteSession()` in the Claude Agent SDK for TypeScript was improved in version 0.3.319 to reject with `ENOTEMPTY` if the session's folder could not be fully deleted. A different failure has its own marker: version 0.3.352 added `code: 'SESSION_NOT_FOUND'` to the error that `deleteSession()` throws for a session that was not found.